**Where teardown inputs go and where the results land**

Inputs and outputs of a competitive teardown in Claude Cowork live in the same place. Files such as `our-product-overview.docx` and `positioning-one-pager-q1.pdf`, plus optional competitor captures like `acme-pricing-apr.png`, are gathered in a single local folder. After you select that folder in Cowork's chat bar, Claude draws on its contents and saves the finished matrix and gap brief there too. This location is known as the working folder.